Read requests from a `limited` cloud sandbox in Claude Managed Agents (beta) are judged by who owns the key. Reading agents, sessions, environments, deployments, vaults or vault credentials is unaffected with a key from the session's organization and returns 403 with a key from another organization. Another organization's key also gets 403 for archiving vaults or vault credentials and for reading memory stores, memories or memory versions. These errors reach sandboxes in stages from December 14, 2026.